One endpoint in a podcast show-notes generator was switched from `client.messages()` to `client.beta().messages()`. The developer now wonders whether the small helper that collected the finished reply from the live events can stay as it is.

It needs to change. The Anthropic Java SDK has two accumulators, which are helpers that assemble streaming events into the final message with its content, tool calls, stop reason and usage. Which one fits depends on the path used for the streaming request:

- Streaming through `client.messages()` pairs with `MessageAccumulator`.
- Streaming through `client.beta().messages()` pairs with `BetaMessageAccumulator`.

So the moved endpoint takes `BetaMessageAccumulator`, while the generator's other endpoints, which still call `client.messages()`, keep `MessageAccumulator`. Moving to the beta path is no reason to start joining deltas (the incremental pieces of the reply) by hand, since the beta accumulator exists to build the final message there.